**Do a run's threads use up the session's thread allowance?**

A workflow run in Claude Managed Agents (beta) can create many session threads, because its workflow, a program written by the agent, can start 1,000 agents over the run's life. A developer might expect those threads to count against the session's cap on child threads. They don't: threads that belong to a run are exempt from the session's child-thread limit.